Connect token, server certificate and certificate authority (CA): these are the tunnel credentials of a Claude Enterprise MCP tunnel stack, and each has an expiry date. Any single one of them passing its date is sufficient to break requests sent through the tunnel, even if the other two are still valid. Which renewal tasks apply depends on your certificate option (setup token, **Your own CA**, or **Your own server certificate**), so create a reminder for every credential that your option involves.